The merge gate at a construction-software firm holds a hard-coded table of every plugin check result its author had seen. When a result arrives that is missing from the table, the gate crashes and blocks all merges.

The gate reads marketplace validation reports from the Claude Enterprise Plugins API (`validate_repository` or `validate_archive`), which preview a synchronization of marketplace content. New report codes might be added, so the gate needs a fallback that goes by the code's position in the report:

- An unfamiliar value in `manifest_error_code` means the content could not be validated.
- An unfamiliar `error_code` on a `plugin_errors` entry means a synchronization would skip that plugin.
- An unfamiliar `error_code` on a warning means validation found no reason to skip the plugin.

With that rule, the gate can block on the first two cases and merely log the third, whatever the code is called.